A developer building a poetry-prompt website in PHP finds that visitors stare at a blank box until the whole poem is finished. She wants to handle the reply piece by piece while it is still being written.

Streaming in the Claude PHP SDK (`anthropic-ai/sdk`) fits this goal. The method `$client->messages->createStream()` returns a stream, and a plain `foreach` loop walks through its events as they arrive:

```php
$stream = $client->messages->createStream(
    model: 'claude-opus-5-6',
    maxTokens: 64000,
    messages: [
        ['role' => 'user', 'content' => 'Write a haiku'],
    ],
);

foreach ($stream as $event) {
    // handle each event here
}
```

The call takes the model ID, the token limit and the list of messages as named parameters. That calling style needs SDK v0.5.0 or later. Each `$event` is an object, so the loop body can check its class with `instanceof` before reading from it.